Members, groups, settings, and data in Claude Enterprise all sit inside one enclosing boundary, and that boundary is called an organization. A company gets at least one such boundary for every contract it holds with Anthropic. When planning a rollout, it helps to reserve the word "organization" for this boundary in Claude and to say "your company" for the employer.